The beta header for Claude Managed Agents self-hosted sandboxes has this value:

```text
managed-agents-2026-04-01
```

It is the only header listed as required for the feature, which moves an agent's tool execution from Anthropic-managed cloud sandboxes into infrastructure you control. Beta headers in general give access to experimental features and new model capabilities before they become part of the standard API, and self-hosted sandboxes are in beta on every model.